**Q: For the Claude Code Migration Kit's stress test, I'd start with a few small, simple files so the first run goes smoothly. Good idea?**

No. `prompts/03-stress-test.md` warns: "Easy files make a clean diff and a useless step." Files are picked by criteria, not taste. Claude scores candidates by how many of the rulebook's riskiest sections and gap inventory rows each one exercises, then takes the top scorers up to the file count in the `[3]` placeholder. The selection is written to a report under `migration/stress-test/`, including the scores and file:line proof. Claude doesn't commit that report. Commits are denied in-loop by design, so the commit is queued for you at the gate, the human sign-off point.